A buyer who wants to purchase Claude Enterprise online without talking to a salesperson can do so through the self-serve option. If the organization would rather have dedicated support and advanced options, it contacts Anthropic's Sales team and sets up what is called a sales-assisted Enterprise plan. These two paths, one online and one through Sales, are the ways to obtain the Claude Enterprise plan.